When the transcripts of an eval run are themselves evidence that a team wants stored with its code, including `traces/` in the commit is justified, and otherwise it isn't worthwhile. A single-use eval with no planned rerun needn't enter the repo at all. The `/claude-api build-eval` workflow presents these two cases as "Commit the eval and transcripts" and "Don't commit", next to its recommended commit without `traces/`.